The "Adjust plan" button in Claude's billing settings is the entry point for changing a Claude Pro plan from monthly to annual billing. The full procedure has five steps:

1. Navigate to Settings > Billing.
2. Click "Adjust plan" next to the Pro subscription details.
3. On the upgrade page, select "Get Pro annual plan."
4. Review the annual price on the next screen.
5. Click "Confirm subscription."

The billing period becomes annual immediately after the switch.